**"Content policy enforcement with Claude" (Claude Cookbook, August 2026)**

"Content policy enforcement with Claude" is a Claude Cookbook recipe by Aravind Singirikonda, listed under Agent Patterns, Tools and Multimodal. It compiles a written content policy into deterministic JSON rules and extracts typed fields from both text and images. The verdicts it produces are auditable, and they come from a rule engine that never calls a model.